**A PR review checklist as a Claude Code skill**

A skill, Claude Code's on-demand form of task-specific instructions, is the right home for a PR (pull request) review checklist. The skill activates when the user asks for a review. While the user is writing new code, the checklist doesn't need to be in context, and that is why it fits a skill rather than CLAUDE.md, the file that loads into every conversation.